**Q: Does Claude's voice mode run on some stripped-down model? I use Fable for typed chats and want the same thing out loud.**

Voice mode isn't limited to a lighter model. It can use the same Claude models as text chat, so it handles harder questions as well as quick ones, and the models you see depend on your plan. The exception affects you directly: Claude Fable is not currently available in voice mode.

Otherwise, turning voice mode on starts you with the model you last used in text chat, such as Sonnet, Opus or Haiku, and moves automatically to that model's latest generation.